Five flagged thinking blocks in one Claude Messages API response need not mean five mistakes. If your code trimmed one old tool result and five thinking blocks come after it, all five fail the preserved-thinking prefix check. On a request that carries the beta header `thinking-binding-controls-2026-08-01`, gets no error and omits `thinking.block_binding.prefix_mismatch_behavior`, each is listed separately in `input_transformations` with the reason `prefix_binding_mismatch` and the type `thinking_mismatch_allowed`. Setting that field rules the type out entirely.